**How do I hook up our Microsoft tenant for label blocking, and does that sign-in let Claude read my mail?**

Claude uses this sign-in to check your role and read your list of labels, and it doesn't read files or email with it. To connect a tenant for sensitivity label blocking (beta, Enterprise plans):

1. In a web browser, go to Organization settings > Data and privacy.
2. Open "Blocked sensitivity labels" and click "Connect tenant."
3. Sign in with a Microsoft account that holds a required Microsoft Entra role, such as Global Administrator or Compliance Administrator.
4. Check the name and tenant ID, then click "Connect tenant" to confirm.

Confirm soon, because the Microsoft sign-in expires after a short time.